**Q: Can I stop developers on company laptops from pointing Claude Code at whatever backend they like?**

Yes. Set the `allowedProviders` key in Claude Code's managed settings, which needs Claude Code v2.1.285 or later. The key lists the services a managed machine may reach Claude through, for example the Anthropic API, Amazon Bedrock, or an LLM gateway.

It answers a different question from the two login keys you may already have deployed. `forceLoginMethod` and `forceLoginOrgUUID` govern which account a session uses when it talks to Anthropic, while `allowedProviders` governs which provider the machine can use at all. Because they complement each other, you can deploy all three keys together.